**Moved house. Claude Max subscriber. Where do I change my billing address?**

Open Settings > Billing in Claude, find your current payment method, and click "Update" to the right of it. The change goes through the payment method because, on the Max plan, your billing address is automatically set to match the billing address of the payment method you use. These same steps apply to the Pro plan and to self-serve Team plans. It is worth doing after a move, since the billing address determines how taxes are calculated on your Claude purchases. Sales-assisted Team plans and Enterprise plans work differently: they edit the address directly under Settings > Billing > Billing Addresses.